**Curl habit: `@` on upload paths**

*Coming from curl, I put `@` before every filename out of reflex. When uploading through the Anthropic `ant` CLI, is the `@` part of the syntax too?*

Not for uploads. Some `ant` flags natively take a file path, and those accept the bare path. `--file` on `ant files upload` is an example:

```sh
ant files upload --file ./report.pdf
```

The `@` prefix serves a different purpose in `ant`. It marks a string inside a stdin body or a structured flag value that should be swapped for a file's contents, as in `system: "@./prompt.txt"`. A flag like `--file` already expects a path, so it needs no marker.